**We're building a change history for our API keys from the Claude Compliance API. Can I get before and after values, or only the fact that a key changed?**

You can get both values when the `updates` array is present. The feed at `GET /v1/compliance/activities` records a key update as `platform_api_key_updated`. That activity carries `api_key_id`, the tagged ID of the updated key, and an optional `updates` array. Each entry has a `type` that names the changed field, which is one of "name", "status", "workspace" or "unspecified", along with `previous_value` and `current_value` strings.

A rename could produce an entry like this, where the key names are made up:

```json
{
  "type": "name",
  "previous_value": "test-key",
  "current_value": "staging-key"
}
```

Since `updates` is optional, handle activities that arrive without it.